A marina's berth-assignment tools sit behind an MCP gateway, and its developer needs a definite rule for turning a request away. The requests carry agent tokens, the short-lived JSON Web Tokens that a self-hosted Claude Managed Agents server signs to name an agent. The gateway should accept one only when every test below passes:

- The signature verifies under a key in the published key set.
- `iss` is the issuer URL, and `aud` is this gateway's audience.
- `exp` is in the future, and `iat` is not in the future.
- The header's `typ` is `agent+jwt`, and `token_use` is `agent`.
- An access rule allows the token's `agent_id`.

The last test can't be dropped. Any agent's author can ask for a token for the gateway's audience, so passing the first four tests doesn't show that this agent belongs near the berth tools.